**How many consults per task?**

*Haiku 4.5, coding prompt, advisor tool. Every step?*

No. Anthropic's alternative system prompt for Claude Haiku 4.5 coding executors scales calls to the task. When a task runs longer than a few steps, it asks for at least two calls to the advisor, the stronger model behind the Claude API's advisor tool (beta): one before committing to an approach and one before declaring done. On short reactive tasks, where the tool output just read dictates the next action, the executor doesn't need to keep calling. The prompt explains that the advisor adds most of its value on the first call, before the approach crystallizes. Its Hard rule still requires one call before the first file write, edit, or state-changing bash call.